A document-review task that makes eight Claude API calls is priced call by call and then totaled. Within each call, output, uncached input, cache reads, 5-minute cache writes and 1-hour cache writes carry separate rates. Should the task run on Claude Haiku 5.5, pick the rates per request by prompt length, counting cached tokens both read and written. Responses whose `usage.speed` reads `"fast"` use fast mode rates. For the aggregate figure, turn to the Usage and Cost Analytics API.